Tool search on the Claude API defers tool definitions, marked with `defer_loading`, behind a search step. It pays off when tool schemas run to tens of thousands of tokens. In the Claude Cookbook's cost eval (August 9, 2026), a medium-effort, cached Sonnet agent had schemas totaling a few hundred tokens, so deferral only added tokens: cost rose from about $0.050 to about $0.054 per task, with scores of 8/10 and 9/10. The Python setup, where `tool_search` is the search tool and `always_on` names the tools left loaded:

```python
deferred = [tool_search] + [
    ({**t, "defer_loading": True} if t["name"] not in always_on else t) for t in TOOLS
]
```